**Q: npm and NuGet names, anyone? I'm wiring a Node service and a .NET service to Claude Models on Google Cloud (Anthropic managed) and don't want to guess.**

Each of the two languages has a dedicated package. For TypeScript, install this one, which provides the `AnthropicGoogleCloud` client:

```bash
npm install @anthropic-ai/google-cloud-sdk
```

For C#, add this one, where the client class is `AnthropicGoogleCloudClient`, with the extra `Client` suffix:

```bash
dotnet add package Anthropic.GoogleCloud
```

In both languages, the client resolves your Google credentials and builds the base URL from your project, location, and workspace ID. Keep in mind that the SDK client for Claude Models on Google Cloud (Anthropic managed) is in beta, in TypeScript and C# alike.